# Decision guide: more replicas or a higher limit for a Claude apps gateway

Each replica of a Claude apps gateway limits how many requests it sends upstream at once, and requests beyond the limit wait for a slot. Two changes let the deployment serve more requests concurrently.

| Option | What you do |
|---|---|
| Add replicas | Run more copies of the gateway container. |
| Raise the per-replica limit | Set the `BUN_CONFIG_MAX_HTTP_REQUESTS` environment variable on the container to a whole number from 1 to 65535, then restart the container. |

**If you raise the limit,** monitor memory as you do it. Requests hold memory in the gateway process for as long as they are open.

**If you leave the limit at 256,** memory remains a concern. An overloaded replica keeps growing, because queued requests retain their request bodies. In both cases, give the container enough memory for the peak number of open requests. Running out gets the replica killed, and every stream on it is lost.

**If a CPU autoscaler adds the replicas,** choose the target with care. A replica that has hit its limit queues work and does not trigger a scale-out. The reference point is the `client requests are open` warning, logged while open requests outnumber the limit: find the CPU level replicas show when it appears, and put the target below it.

**If you test first with `load_test_mode`,** interpret the results knowing that requests in such a load test do not wait at the limit. The warning is still logged, so the test shows when open requests pass the limit even though no queue forms there.